**Same bytes on request 40, request 41 and after a redeploy**

A harness for Claude Haiku 5.5 summarizes old history itself and keeps five recent turns as they were. Since the Claude API's preserved-thinking check compares history as sent, those turns need to look identical on each request, process restarts included. A fixed rule computed from the stored compacted transcript achieves this: assistant turns that predate the compaction boundary lose their `thinking` and `redacted_thinking` blocks while text and tool calls stay. That rule is the deterministic thinking strip for a verbatim tail.